**My script loops over our plugins and pulls version history for each. I assumed the 300-per-minute cap was per key and per endpoint, so can I just add a second key to go faster?**

That assumption is off on both counts. For List Plugin Versions in Anthropic's Plugins API (Claude Enterprise organizations only), the limit of 300 requests per minute applies to the organization the key was created in. If the key has no organization of its own, the parent organization is the one counted. A second key from the same organization therefore draws on the same allowance. The allowance is also shared by all Plugins API `GET` requests and validation requests, so calls to `GET /v1/organizations/plugins/{plugin_id}/versions` compete with those other calls. Raising `limit` (up to 1000 items per page) reduces how many requests a long history takes.